An operations engineer at a game studio deleted a note from her agent's memory store last week and now wants to read what it said. She assumes that the history disappeared with the note.

In the Claude API's beta memory stores, it did not necessarily disappear. Memory versions, the entries that record each change to a memory, belong to the memory store rather than to the memory, so they stay after the memory is deleted. Each version is kept for at least the version retention period, counted from when it was written. The exception is deleting the store itself, which ends that guarantee.

If the store still exists and she has a version's `memver_...` ID, she can request it with `GET /v1/memory_stores/{memory_store_id}/memory_versions/{memory_version_id}`.